**When `initial_events` is dropped**

`initial_events`, the Claude Managed Agents parameter that seeds a session on `sessions.create`, is dropped at the gateway, not rejected, if the organization's beta header doesn't carry it yet. Detect this by polling `sessions.retrieve` while the status is `idle`. A session that remains idle and has no events never received the field. This Python check (`anthropic>=0.118.0`) runs on a newly created `session`:

```python
import time

BETAS = ["managed-agents-2026-04-01"]
deadline = time.monotonic() + 60
while session.status == "idle" and time.monotonic() < deadline:
    time.sleep(1)
    session = client.beta.sessions.retrieve(session.id, betas=BETAS)
if session.status == "idle":
    events = client.beta.sessions.events.list(session.id, limit=1, betas=BETAS)
    if next(iter(events), None) is None:
        raise RuntimeError("initial_events was dropped")
```